Multi-agent orchestration, MCP in production and autonomous agent design were the technical topics when three makers of AI-native products compared how their stacks were put together. Each of them, Cognition, Gamma and Harvey, also spoke about the tradeoffs it had worked through. That conversation took place at Code with Claude, in the session called "Building AI-native: Inside the stacks powering Cognition, Gamma, and Harvey".